`setting_sources` is an option of the Claude Agent SDK for Python, added in version 0.1.0, that specifies which filesystem settings locations to load. The locations are `"user"`, `"project"` and `"local"`. This fine-grained control improves isolation for CI/CD, testing and production deployments. Since 0.1.53, filesystem settings load unless the developer opts out. The example names all three locations:

```python
from claude_agent_sdk import ClaudeAgentOptions

options = ClaudeAgentOptions(setting_sources=["user", "project", "local"])
```